Attaching a memory store to a Claude Managed Agents session on Amazon Bedrock (beta) without choosing an access mode results in `read_write`; the other mode is `read_only`. The session response reports the mode in `access`. Two identifiers accompany it: the store's own `memstore_...` value in `memory_store_id`, and a `sesrsc_`-prefixed `id` for the session resource. Any guidance written for this particular attachment appears in `instructions`. The entry carrying these fields has `type: "memory_store"` and is a `BetaManagedAgentsBedrockMemoryStoreResource`.